A wine importer's app turns tasting notes into records with fixed fields, and its lookup tool is marked `strict: true`. The company encrypts Claude Platform data with its own key, and the developer is considering a switch to a Claude Fable model.

The app depends on structured outputs, which include `strict: true` on tools. In organizations that use customer-managed encryption keys (CMEK), structured outputs are turned off with Claude Fable or Claude Mythos models. The restriction is stated for the CMEK organization, so the move to Claude Fable would cost the app this feature.

With other models, structured outputs remain an option, and the data they store at rest is encrypted with the customer's key. To keep the fixed fields and the strict tool, the developer should choose a model outside the Claude Fable and Claude Mythos families.